**Can admins see who's using what on the Claude API?**

With personal keys and service account keys, admins can track usage per account. These are two kinds of API keys that you create in the Claude Console. A personal key acts as the specific user who created it, and a service account key acts as a specific service account. Because every such key stands for one identifiable account, its usage can be tracked against that account. For example, calls made with a colleague's personal key are made as that colleague, while calls made with a service account key are made as that service account.